**`inferenceCredentialHelperArgs`**

`inferenceCredentialHelperArgs` is a JSON array of strings that Claude Desktop on 3P passes to the credential helper, the executable that prints the inference token. Every entry becomes one argument, in order and exactly as written. Without the key, the helper gets no arguments.

```json
{
  "inferenceCredentialHelper": "/opt/corp/bin/corp-cred-helper",
  "inferenceCredentialHelperArgs": ["--environment", "production"]
}
```

That configuration runs `/opt/corp/bin/corp-cred-helper --environment production`. A single installed script can thus serve users in different environments or tenants.